A live-sports captioning service sends all its Claude traffic to Amazon Bedrock. On match nights the developers want a second place to send requests if the first is unavailable, and they worry that another AWS route would just draw on the same capacity.

Claude Platform on AWS, the Anthropic-operated offering billed through AWS Marketplace, uses a separate capacity pool from both the first-party Claude API and Amazon Bedrock. Workloads can run on more than one platform and fail over between them.

The team can keep Bedrock as its primary route and add Claude Platform on AWS as the fallback, at base URL `aws-external-anthropic.{region}.api.aws`. The failover code should account for the differences between routes. Bedrock serves either `/anthropic/v1/messages` (`bedrock-mantle`) or Converse / InvokeModel (`bedrock-runtime`), while Claude Platform on AWS serves the Claude API at `/v1/{endpoint}`.